Production for a trivia-night app runs on Kubernetes, while its test stack runs on Docker Compose. Both use self-hosted Claude Managed Agents, and the developer wants restore notes saying where to silence the timed question-writing jobs on each.

Those jobs are scheduled deployments. After restoring a backup from 0.20.0 or later, they run on the backup's schedules unless paused before a server starts. On Kubernetes, connect to `<database>` as `<role>`, the names in the connection string, and run:

```sql
UPDATE deployments SET paused = TRUE, next_run_at = NULL
  WHERE archived_at IS NULL AND NOT paused RETURNING id;
```

On Docker Compose, run the same statement from the old release's Compose directory:

```bash
docker compose exec -T postgres sh -c 'psql -U "$POSTGRES_USER" -d "$POSTGRES_DB" \
    -c "UPDATE deployments SET paused = TRUE, next_run_at = NULL WHERE archived_at IS NULL AND NOT paused RETURNING id"'
```

Either way, keep the output, since it lists the paused IDs.